A nonprofit's grant officer remembers that the budget came up in a call sometime last spring but cannot recall which one. She wants to find it by topic rather than scroll through months of meetings.

The Zoom plugin in anthropics/knowledge-work-plugins gives access to `search_meetings` on the main Zoom MCP server. It is a read-only tool for semantic meeting discovery, with the verified scope `meeting:read:search`. Every parameter is optional: `q` holds the query keyword, `from` and `to` bound the range as UTC datetimes, and `page_size` sets results per page, defaulting to 50 with a maximum of 300.

```json
{ "q": "budget", "page_size": 50 }
```

For further pages she passes `next_page_token`, which expires in 15 minutes, so a token saved for the afternoon will no longer be valid.